**Decision Guide: Which Part of the Lusha Plugin for Claude Fits the Task?**

The Lusha plugin, available in the Claude marketplace, lists six components: enrich-contact, lookalike-prospect, outreach-research, outreach-sequence, prospect and save-or-export. This guide covers four common situations.

**You have a person's name and need a way to reach them.** The match is enrich-contact. It looks the person up and returns their verified phone numbers, their email and context about their company. Requests such as "look up [name]" or "find [name]'s phone number" are what it is meant for.

**You have good examples and want more like them.** Choose lookalike-prospect. Given a set of references, it finds similar companies or contacts and then enriches the results, meaning that it adds verified phone numbers to them. A typical request is "find companies like my best customers".

**You need to set down how your company presents itself in outreach.** Here outreach-research applies. It produces a reusable outreach positioning brief that answers four questions: what the company sells, which personas it sells to, what proof it has, and which competitors it faces. The component is used whenever a user asks to build, review or update such a brief.

**You have results in the conversation and want to keep them.** That calls for save-or-export, which offers two destinations for Lusha contacts or companies. One is a table in Lusha Workspace. The other is your CRM (customer relationship management system), where Salesforce and HubSpot are named along with other supported CRMs.